An engineer at a photo-archiving startup issues one long-lived renewal credential per user and reuses it forever. She plans to begin replacing them, with a background job that cancels the old one now and delivers the new one later. Her remote MCP server is used from Claude.

Replacing them is refresh token rotation, and it is the right move for public-client connections. Dynamic Client Registration (DCR) registers Claude as a public client, and a Client ID Metadata Document (CIMD) normally does too. The MCP authorization spec adopts OAuth 2.1's requirement to rotate or sender-constrain refresh tokens for public clients.

The background job is the part to drop. If her authorization server rotates, it must return the new refresh token in the same response that invalidates the old one. She moves both steps into the token endpoint's reply to Claude's refresh request, which avoids refresh failures.